Someone starting a new MCP server or client needs to know which features still work but should be left out of fresh code. With the 2026-07-28 revision of the Model Context Protocol specification, three features moved into that group through SEP-2577. They continue to function completely during the deprecation window, yet new implementations should not add support for them. The three deprecated features are Roots, Sampling, and Logging.